`agent`, `environmentID`, `asyncTools`, `vaultIDs` and `resources` are the five arguments in the PHP call that starts a Claude Managed Agents (beta) session with a GitHub repository mounted. `vaultIDs` lists a vault, the store that holds the credential for GitHub's MCP (Model Context Protocol) server. `resources` describes the repository, which brings a separate `authorization_token`. `asyncTools` is set to `['type' => 'enabled']`.

```php
$session = $client->beta->sessions->create(
    agent: $agent->id,
    environmentID: $environment->id,
    asyncTools: ['type' => 'enabled'],
    vaultIDs: [$vault->id],
    resources: [
        [
            'type' => 'github_repository',
            'url' => 'https://github.com/org/repo',
            'mount_path' => '/workspace/repo',
            'authorization_token' => 'ghp_your_github_token',
        ],
    ],
);
```